**Five mistaken beliefs about the `ant` CLI, corrected**

`ant` is the terminal client for the Claude API. These assumptions about it are wrong.

**"Windows developers are left out."** They can install it inside Windows Subsystem for Linux (WSL) with the curl command, `curl -fsSL https://platform.claude.com/install/ant.sh | sh`. One caution applies: after signing in with the CLI inside WSL, run your code inside WSL too, so that the code finds the sign-in.

**"The browser login is the only way in."** `ant auth login` is one method among several. The CLI can also authenticate with an API key, with Workload Identity Federation, or with Google Cloud credentials for Claude Models on Google Cloud (Anthropic managed).

**"Getting one field out of a response takes `jq`."** Response filtering and output formatting are part of `ant`. Its `--transform` query extracts response fields with no additional tool installed.

**"List endpoints need a paging loop in the script."** `ant` handles pagination of list endpoints automatically, and this is one of the ways in which it improves on `curl`.

**"The completion command is typed the same way in every shell."** PowerShell differs from bash, zsh and fish in form: `'@completion'` is written in quotes, and the shell argument is `pwsh`. The first command below loads completion, and the second appends the script to your profile so that it persists across sessions:

```powershell
ant '@completion' pwsh | Out-String | Invoke-Expression
ant '@completion' pwsh >> $PROFILE
```